**Can a server apply a special rule to overwrites? (Inference hooks)**

Treating an overwrite differently from a first-time upload isn't possible from the request alone, because nothing in it marks which case applies. When a Claude Enterprise member's upload replaces a stored file, the AI security server sees the old file's name in `file_name` next to details of the new file in the remaining `file` fields. Consistency comes from judging only the data at hand, which gives identical files identical answers. This request is the Inference hooks file frame, sent under file checks, a beta feature.